**Structured outputs availability: seven platform entries**

Structured outputs, which constrains Claude's reply to a JSON schema, has stable status on seven platform entries:

- Claude API
- Amazon Bedrock
- Amazon Bedrock (bedrock-runtime)
- Claude Platform on AWS
- Claude Models on Google Cloud (Anthropic managed)
- Claude Models on Google Cloud (Google managed)
- Microsoft Foundry

None of these is marked as beta.